**How does my MCP server tell a client that a resource is Markdown? And is there a place for extra hints about how the client should treat it?**

The `Resource` type in the Model Context Protocol (MCP) 2026-07-28 schema has an optional field for each need. `mimeType` is a string giving the resource's MIME type, if known, which for Markdown is `text/markdown`. `annotations` carries an `Annotations` object, which the client can use to decide how the resource is used or displayed.

```json
{
  "uri": "file:///project/README.md",
  "name": "README.md",
  "mimeType": "text/markdown",
  "annotations": {
    "audience": ["user"],
    "priority": 0.8
  }
}
```

`Annotations` has three optional fields: `audience`, `priority` and `lastModified`. If your server can't determine the MIME type, leave `mimeType` out, because only `name` and `uri` are required.